**In review**, **Active**, and **Not approved** are the statuses that a Sign in with Claude app (beta) can show after submission in the Claude Console. **In review** appears first unless Anthropic approves immediately, and test users keep their ability to sign in meanwhile. **Active** opens sign-in to any Claude user. **Not approved** leaves it with test users alone, and getting another review means contacting Anthropic support. The outcome usually arrives by email, addressed to the person who published the app.